While setting up a mobile app project, Lucas asks Claude Code to fetch files from a vendor's server. The request stops with this message:

```
CONNECT tunnel failed, response 403
```

The error comes from Bash sandboxing, the Claude Code feature that restricts which hosts, meaning websites or servers, Claude's shell commands can reach. The message `Connection blocked by network allowlist` has the same fix, which has two steps:

1. Add the vendor's host to the `sandbox.network.allowedDomains` list.
2. If the request still fails, ask Claude why the sandbox network proxy refused the host. The reason it gives points to the next fix.

If Lucas's organization requires Bash sandboxing, he should save the change in `~/.claude/settings.json`, because Claude Code can then ignore a project's `.claude` settings files.